A live-typing assistant feels sluggish on Claude Sonnet 5.6, and someone proposes going straight to a model that doesn't think. That skips two cheaper steps. The Messages API request should first carry `output_config={"effort": "low"}` (Python form). If latency remains a problem, the prompt can tell the model to think less, though results may get worse, and reasoning-heavy tasks are the most exposed. Only after both attempts fall short should the team run Claude Sonnet 5.5 with thinking switched off. Teams already on Claude Sonnet 5.5 would simply stay there.